Input billing on a long Claude conversation can include reasoning from previous turns. This happens when an application resends assistant turns, unaltered from what the API returned, with their thinking blocks in place. Claude can then continue from that earlier reasoning. Not every returned block is necessarily usable, though. The blocks that qualify remain in the model's context and count as input on models that support the feature making this decision, such as Claude Sonnet 5.5. That feature is called preserved thinking.